To begin collecting account events such as `trusted_device_enrolled` for staff at both `example.com` and `eu.example.com`, a parent organization has to verify the two domains individually. The Compliance API Activity Feed records from the time of each verification onward and does not fill in prior activity. If that parent organization requires SSO, everyone on a newly verified domain must use it too. The procedure is the **Verify your domain(s)** step in Set up single sign-on (SSO).